A contractor named Tomasz is scripting a cap on a game studio's prototype workspace and is unsure which two identifiers belong in the URL. He first guessed that a model name went at the end. The Claude API's Set Workspace Rate Limits endpoint takes two path parameters, and neither is a model name:

```
POST /v1/organizations/workspaces/{workspace_id}/rate_limits/{rate_limit_id}
```

`workspace_id` is the ID of the workspace whose limits will change. `rate_limit_id` is the `id` of the organization's rate-limit entry to set overrides for, so it picks out the rate-limit group being adjusted. Tomasz fills the first slot with the prototype workspace's ID and the second with the organization entry's `id`. The endpoint also accepts an optional `anthropic-version` header, which he can send as `anthropic-version: 2026-10-21`.